**Q: I started Claude Code with `--mcp-config` and `--allowedTools`, quit, and ran `claude --continue`. My MCP servers are gone. Is that a bug?**

That is expected behavior. When you resume with `claude --continue` or `claude --resume`, Claude Code doesn't restore launch flags such as these, so pass them again:

* MCP servers: `--mcp-config`
* Plugins: `--plugin-dir`
* Directories: `--add-dir`
* Extra settings: `--settings`
* Fallback models: `--fallback-model`
* Tool access: `--tools`, `--allowedTools`, `--disallowedTools`

Two cases involving background sessions work the other way. If you reopen a background session while it is still running, or resume a stopped background session by its full session ID with `--bg`, leave the launch flags off.